**Q: When I set up TechWolf's Content Studio for a new author, I assume it just copies a template and I tailor everything by hand afterwards. Is that how it works?**

Copying the template is only the first half. The skill for this job is `setup-content-studio`, which sets up a new content studio for a person. According to the plugin's listing on the Claude marketplace, it copies the plugin template and then adapts it to that person's voice, themes and content types.

The adaptation happens through what the listing calls "interactive discovery." Tailoring the studio to the author is therefore part of what `setup-content-studio` does during setup. The plugin's entry-point skill, `content-studio`, can also be used to start setup for a new author or repository.